**`ip_not_in_allowed_range` (`403`) and the IP allowlist**

This value of `error.details.error_code` means that a project tags request reached the Claude Admin API from outside the organization's IP allowlist. The status is `403`, and the fix is to send the request from an allowed address. It differs from a `403` with no error code, which in the project tags beta means that the Admin API key lacks the scope the request needs.